Information-only controls in claude.ai Security posture have no recommended value, so they are reported and left unrated. `allowed_invite_domains` is an example. The result for such a control is `descriptive`, and it stays `descriptive` even if a person records an attestation (a statement of how the organization stands on the control). The same result also goes to controls that do not apply and to controls that could not be read.